**`subscriptions/listen` for tasks in the MCP Tasks Extension**

`subscriptions/listen` (see SEP-2575) is the request that a Model Context Protocol (MCP) client sends to begin listening for task status notifications. The Tasks Extension (SEP-2663, created 2026-04-27) has the client list the IDs of the tasks it is interested in under `params.notifications.taskIds`, an optional array of strings:

```typescript
export interface SubscriptionsListenRequest extends Request {
  method: "subscriptions/listen";
  params: {
    // Other existing fields...
    notifications: {
      taskIds?: string[];
      // Other existing fields...
    };
  };
}
```